Call budget, citation and card rules are needed for every answer from Equibles, the stock research plugin in the Claude marketplace, and the plugin keeps them in a skill. That skill is named "equibles", in lowercase. Because it holds those rules, its description gives a timing instruction: load it ahead of the first Equibles MCP tool call in any conversation.